A technical writer, Emeka, built a skill around a 150 KB style manual, and a colleague packaged a plugin with 600 KB of reference text. Their administrator wants to know how the security check copes with uploads that big.

Skill scanning in Claude Desktop on third-party (3P) handles large content separately. A skill with a text file over 100 KB, or a skill or plugin with over 400 KB of text in total, is scanned by one of the models that allow larger skills. Both uploads cross a threshold, so the administrator should check the organization's model list for such a model.

If the list has none, the outcomes differ. In Claude Desktop 20.12914.0 or later, the usual model scans the plugin in parts. Emeka's skill wouldn't be saved, because without such a model the app refuses a skill with a text file over 100 KB.